`control_failed` is the attestation `status` that the Compliance API Activity Feed shows when someone attests to a Security posture control as Failed. A SIEM (security information and event management) rule can alert on it so that someone follows up on the control. Anthropic's sample query, written in no particular query language, also leaves out `system_actor`, since an automatic change keeps the `status`:

```sql
type == "org_security_control_attestation_updated"
AND status == "control_failed"
AND actor.type != "system_actor"
```